The SignNow MCP server for Claude has a group of retrieval tools, each with a name that begins with `get_`. The group includes these four:

```
get_invite_status
get_document_download_link
get_signing_link
get_document
```

They sit among the 16 tools that the server offers for managing eSignature workflows in a user's SignNow account through conversation with Claude.